**Skill and Command Compared: The Two Tools in CLAUDE.md Management**

The CLAUDE.md Management plugin maintains CLAUDE.md files, which serve as project memory for Claude in a codebase. It has two tools, and they start from different material. The claude-md-improver skill examines the files that already exist, while the `/revise-claude-md` command draws on what happened in a session.

| | claude-md-improver | `/revise-claude-md` |
|---|---|---|
| Kind of tool | Skill | Command |
| Starting point | All CLAUDE.md files found by scanning the repository | Learnings at the end of a session |
| What it looks at | Commands, architecture, gotchas, conciseness | Bash commands discovered, code patterns followed, environment quirks encountered |
| What it produces | A detailed quality report with scores and grades, then targeted additions | Suggested updates to the appropriate CLAUDE.md or .claude.local.md file |

The skill works as an evaluator. It measures each file against four quality criteria, reports scores and grades, and then proposes additions aimed at the gaps it has discovered.

The command works as a recorder. It is meant to be run after a productive session, when there are new insights to capture. Those insights might be a bash command that turned up during the work, a code pattern that was followed, or a quirk of the environment that was encountered. Its suggestions go to whichever file is appropriate, either a CLAUDE.md file or a .claude.local.md file.